**`anthropic::json_schema::transform()` in the Claude Rust SDK**

`anthropic::json_schema::transform()` prepares a raw JSON schema for structured outputs, the Claude API feature that makes Claude's response follow a schema. It takes constraints that the API does not support, of which `minimum` is one example, and moves them into the descriptions of the fields. The schema is passed through this function before the request is sent.